**Parts of the EU AI Act can honestly be read two ways. What does the gap analysis skill in claude-for-legal do when the text is unclear?**

It does not settle the question. The reg-gap-analysis skill, in the ai-governance-legal plugin of Anthropic's claude-for-legal repository, states that it doesn't interpret ambiguous regulatory language authoritatively, and it notes that the EU AI Act in particular has significant interpretive questions that aren't resolved yet. When a regulation is genuinely ambiguous, the skill tells Claude to say so and to state the conservative read. If the issue is material, Claude is also told to flag it for outside counsel. The skill's reasoning is that legal teams need to know when they are on solid ground and when they are making a judgment call.